# Self-test: devices, scopes and keys

Four problems follow on signing in with Claude, a Beta Service, each with its answer.

**1. Mei signs in to a CLI app on her laptop, then to the same app on her desktop. Both requests use `openid offline_access`. What can happen to the laptop's tokens?**

The desktop sign-in can end them. The rule applies when both sign-ins include `offline_access` and nothing beyond sign-in scopes, and it reaches across devices. The laptop's refresh token stops working at the code exchange, and its access token follows within a few minutes.

**2. A person approved `openid email profile offline_access`. Yesterday's refresh sent a narrower `scope` without `profile`. How does the app get `profile` back?**

It leaves `scope` out of the next refresh. That returns all approved scopes that are still on for the app, and an earlier narrower refresh doesn't prevent it. When `scope` is sent, it may name only scopes that the person approved.

**3. The key set at `jwks_uri` holds several keys. Which one verifies a given ID token?**

The one whose `kid` and `alg` match the values in the ID token's header. ES256 tokens pair with P-256 elliptic curve keys, and RS256 tokens with RSA keys.

**4. An app wants to learn whether a person's access has ended. What does it send, and under which rules?**

It sends a token request with `grant_type` set to `refresh_token` and its stored `refresh_token`, to obtain a current ID token. The sign-in refresh rules govern it. The refresh rules in OAuth endpoints and parameters and in Refresh the OAuth tokens are for billing connections only.